The words in parentheses matter when a developer on Google Cloud wants Claude agent sessions to appear in an observability platform. With "(Google managed)" after Claude Models on Google Cloud, the OpenTelemetry listing stops at the Messages API. Tracing of Managed Agents under OpenTelemetry, the vendor-neutral standard for traces, is listed for the other offering, on all models and together with the Messages API: Claude Models on Google Cloud (Anthropic managed).